A Claude Code feature can break when the service that relays its requests fails to pass along the capability that the feature relies on. Because each Claude Code release brings new capabilities, this risk recurs, and the relaying product has to be updated to keep pace. That ongoing work is the cost of running an LLM gateway: in exchange for central control of credentials, usage, costs, logging, and providers, the organization takes on a piece of infrastructure to operate.